A `Prompt` definition in the Model Context Protocol (MCP), version 2026-07-28, describes one prompt template that a server offers. Its `name` is the unique identifier for the prompt. Four further fields are optional: `title` is a human-readable name for display, `description` is a human-readable description, `icons` is an array of icons for user interfaces, and `arguments` is a list of arguments for customization. This definition uses all five fields:

```json
{
  "name": "code_review",
  "title": "Request Code Review",
  "description": "Asks the LLM to analyze code quality and suggest improvements",
  "arguments": [
    {
      "name": "code",
      "description": "The code to review",
      "required": true
    }
  ],
  "icons": [
    {
      "src": "https://example.com/review-icon.svg",
      "mimeType": "image/svg+xml",
      "sizes": ["any"]
    }
  ]
}
```